**Q: How do I add the Claude provider for Apple's Foundation Models framework to my Swift project?**

The package is Claude for Foundation Models, which is in beta and requires Xcode 27 (beta). Declare it in the `dependencies` of your `Package.swift`:

```swift
dependencies: [
  .package(url: "https://github.com/anthropics/ClaudeForFoundationModels.git", from: "0.1.0")
]
```

If you prefer Xcode's interface, choose **File** > **Add Package Dependencies…** and enter that same repository URL. Next, add `ClaudeForFoundationModels` to the dependencies of the target that will use it. Finally, import the module alongside Apple's framework in your Swift files:

```swift
import FoundationModels
import ClaudeForFoundationModels
```